"Checked out on paper" and "Could not verify" are two fields of an investigation entry in `lessons.md`, the incident log of Anthropic's On-Call Kit. The first lists everything that should make the system work, each item verified, which the template calls the signature move before declaring a mystery. The second records what was not verified, why, and the exact one-line command the owner should run.

```
- Checked out on paper: {{everything that SHOULD make it work, each
  verified ✅ — the signature move before declaring a mystery}}
- Could not verify: {{what, why, and the exact one-line command the owner
  should run — hand the human a grep, not a mystery}}
```